A small nonprofit wants its Java grant-tracking tool to hand staff a finished file after Claude works through a funder's requirements. So far the developer has been copying Claude's text reply into a file by hand-written code. Agent Skills on the Claude API fit this job, since their output can be downloaded as a file.

In the Java SDK, Agent Skills are non-beta, so the request goes through `client.messages()` and not `client.beta().messages()`. Three types make up the request side: `ContainerParams`, `SkillParams` and the code execution tool `CodeExecutionTool20260521`. The date suffix matters, because the SDK has other dated code execution classes; programmatic tool calling, for example, uses `CodeExecutionTool20260120`.

Once the tool has the id of the output file, it fetches the file through the files service:

```java
client.files().download(fileId)
```